**Which parts of the Zoom Meeting SDK for macOS tend to change, according to the Zoom plugin for Claude?**

The plugin's macOS Reference Map, a file in the Meeting SDK macOS skill of the partner-built Zoom plugin (anthropics/knowledge-work-plugins repository), answers this under the heading "Drift Signals to Watch". It names two such signals of change in the SDK.

One is frequent growth in the `globals*` pages and in the controller interfaces. The `globals*` pages are among the key entry pages that the map lists for the macOS API reference, and the ZoomSDK service/controller interfaces are one of its notable API areas. The other signal is that AI Companion and smart-summary-related surfaces have been added across recent versions of the SDK.